**Q: Do I need to add the fallback credit beta by hand when I use refusal fallback middleware in the Claude Go SDK? I can't find the `betas` setting that our Python code has.**

**A:** No, and the setting doesn't exist there. The Go and PHP SDKs always send `fallback-credit-2026-07-01` from the client-side refusal fallback middleware (beta).

The `betas` option belongs to the Python, TypeScript, C#, Java and Ruby versions. It lists the betas that the middleware adds to every request it handles, and its default is the same value, `fallback-credit-2026-07-01`, so those SDKs also send it unless you change the option. Setting `betas` to an empty list sends no betas, and refusals then arrive without a credit token.